**Bootstrapping admin access for automation**

To give an automated job admin-scoped access to your Claude API organization through federation, you need a federation rule that grants `org:admin`. Declaring that rule as an `anthropic_federation_rule` in the Anthropic Terraform provider isn't the route, even if the provider already runs with an `org:admin` credential. Rules granting this scope belong to a set of changes that `org:admin` alone doesn't permit, and the tool for making them is the Claude Console.